**I'm new to this and writing a little script to look at the people in our organization. Which calls let me list everyone, look up one person, and edit their record?**

All three are on `client.beta.organization.users`, a beta resource in the Anthropic Python SDK. Start with `list(**params)`, which sends GET /v1/organizations/users and gives you a `SyncPage[BetaOrganizationUser]`. For a single person, `retrieve(user_id)` sends GET /v1/organizations/users/{user_id}. To modify a user, `update(user_id, **params)` sends POST /v1/organizations/users/{user_id}. Both `retrieve` and `update` return a `BetaOrganizationUser`.

```python
users = client.beta.organization.users.list()
user = client.beta.organization.users.retrieve(user_id)
```